A museum educator is building a tour booking app by chatting with Claude and asks a practical question: can she look at it first, or will a half-finished page suddenly be visible to teachers?

Through the Softr connector, which gives Claude access to a workspace in Softr, the AI app builder, Claude can preview the result of what it builds. Publishing live is a separate step that Claude takes when the user asks it to. So she can have Claude preview the booking pages, request changes, preview again, and only then tell Claude to publish. Until she gives that request, the previewing step is how she checks the work.